**One command to check authentication and capacity on a Compose host**

Two things decide whether a Claude Enterprise MCP tunnel on Docker Compose passes its connection check behind an HTTP forward proxy. Anthropic must have accepted the connect token, visible as `relay authenticated` lines that name your routes, and no line may say `at capacity`. A single filtered log read covers both, issued from the deployment directory:

```bash
docker compose logs tunnel-client | grep -E "relay authenticated|at capacity"
```